**What's the actual fix for `model_binding_mismatch`? I'm new to preserved thinking and my Claude API app sends easy turns to an older model.**

That result means the model now handling the conversation cannot read the `thinking` blocks an earlier model produced. Start by sending the same `messages` to every model. The one exception is a model that rejects `role: "system"` messages, for which you leave those out.

The rest is a routing decision with two options. You can pin the conversation to the model that produced the thinking, which keeps the reasoning in use. Or you can keep your routing and accept that the older model's turns run without the newer reasoning. If you choose the second, record it as reasoning lost by routing, since it is not a history edit.